**Q: How long did Qonto take to ship its first AI agent?**

Six weeks. Qonto's AI agent project started in November 2025, and the first agent was released six weeks later with several thousand beta customers, according to Anthropic's case study on the company. Qonto is a financial institution whose agents work inside customers' bank accounts, yet the case study says that its rigor over security and model evaluation did not slow the build. Sophie Cornay, Business Unit Manager of Qonto's AI Lab, credited the speed partly to Qonto's legal, risk and security teams, which co-built the solution.